A `thinking_delta` event with an empty string proves nothing about the thinking block around it. In a Claude API stream, such an event can occur in a block of reasoning that also carries text. Chunk size is no signal either: the stream processes content in batches, so large pieces of thinking text can land between smaller ones.

```json
{"type":"thinking_delta","thinking":""}
```